**My understanding is that Claude can borrow the shape of a curriculum lesson from the Knowledge Graph but can't copy its wording. Have I got the k12-lesson-plan-creation rule right?**

Yes. The copyright guardrail in Anthropic's k12-lesson-plan-creation skill says content must always be original. Curriculum materials from the Learning Commons Knowledge Graph are allowed to inform six things and nothing more: structure, scope, text selection, phenomenon selection, problem context, and lesson-arc design. Verbatim reproduction is banned for student-facing text, teacher notes, comprehension questions, investigation prompts, discussion questions, activity narratives, and problem contexts. Problem context appears on both lists, so a curriculum's context may guide the design but its wording may not be copied.